**Lab exercise: measure one PDF under two Claude tokenizers (Python SDK)**

This exercise finds out how much a PDF prompt grows when it moves from Claude Opus 4.6 to Claude Fable 5.2. It relies on one property of the Claude token counting endpoint: the count follows the tokenizer of the `model` passed in the request.

**Step 1.** Read the PDF and encode it as base64. The endpoint does not support `url` or `file` document sources. Base64 PDFs must meet the same PDF requirements that the Messages API sets.

**Step 2.** Build one user message with a `document` block and a `text` block, and keep it unchanged between calls.

**Step 3.** Count it once per model.

```python
import base64
import anthropic

client = anthropic.Anthropic()

with open("/path/to/document.pdf", "rb") as pdf_file:
    pdf_base64 = base64.standard_b64encode(pdf_file.read()).decode("utf-8")

messages = [
    {
        "role": "user",
        "content": [
            {
                "type": "document",
                "source": {
                    "type": "base64",
                    "media_type": "application/pdf",
                    "data": pdf_base64,
                },
            },
            {"type": "text", "text": "Please summarize this document."},
        ],
    }
]

for model in ["claude-opus-4-6", "claude-fable-5-2"]:
    response = client.messages.count_tokens(model=model, messages=messages)
    print(model, response.json())
```

**Step 4.** Compare the two `input_tokens` values. Their difference is the tokenizer effect for this particular request.

**Interpreting the result.** Prompts on Claude Fable 5, 5.1 and 5.2 and Claude Mythos 5, 5.1 and 5.2 count roughly 30 percent more tokens than on models before Claude Opus 4.7, a group that includes Claude Opus 4.6. The exact increase depends on the content, so this PDF need not land on that figure.